**I just had a process server drop something on my desk, and I'm new to the claude-for-legal litigation plugin. Is there a skill for this, and how do I call it?**

There is: subpoena-triage, in the litigation-legal plugin of anthropics/claude-for-legal. Its description says to use it when someone says "we got a subpoena" or "served with a subpoena", or shares a subpoena, a CID (civil investigative demand) or a third-party document request to evaluate. The command is `/subpoena-triage`, and the skill declares this argument hint:

```
argument-hint: "[path-to-subpoena] [--slug=custom-slug]"
```

The first argument is the path to the subpoena file, though you can also drop the document into the session. The slug is the short name used for the `inbound/[slug]/` folder where the triage is written.